A DevOps engineer has told her team's coding agent to run a security check before submitting changes, but she wants something firmer than an instruction. She is deciding where the mandatory checkpoint belongs.

Anthropic Deputy CISO Jason Clinton described two placements in his July 21, 2026 article on securing Anthropic's software development lifecycle. Some Anthropic customers integrate the `/security-review` command with a PreToolUse hook, which makes the step a harder gate at the coding stage. The command looks for places where potential attacker-controllable input enters, scans for suspicious links and verifies its findings.

Clinton calls the hook approach "also effective." His own team chose differently and put its hard code review gate at the test/CI (continuous integration) stage of the cycle. At Anthropic's coding stage, reviews happen while Claude generates the code, through a security guidance plugin.